<Angle brackets> inside a passage of example text signal that the protocol writer must insert specific information at that spot. Example text itself appears in [regular font], which distinguishes it from the other kind of text, instruction/explanatory text, set in *italics*. These formatting conventions belong to `FDA-Clinical-Protocol-Template.md`, the clinical trial protocol template included in the clinical-trial-protocol skill of Anthropic's anthropics/healthcare repository.